The co-founder of a software startup, Henrik, has found a strong candidate who lives abroad. He has already hired a few people in other countries, and he wants to know whether this candidate's country is open to him and whether his recent overseas hires still have setup steps to finish.

Henrik's company hires through BambooHR's employer of record offering, and that condition is what matters here. Customers hiring through that offering can use the BambooHR connection to Claude, found in the Claude marketplace, to see global workers, outstanding onboarding steps, and which countries they can hire in. With BambooHR connected, Henrik asks Claude which countries he can hire in and checks for the candidate's. He then asks to see his global workers and the onboarding steps still outstanding. These abilities are in addition to the connection's employee, time off, reporting, hiring and goal features.